**Form Design & Copy plugin: what text does it actually write?**

Automations.app's listing in the Claude plugin marketplace names five kinds of form copy that the Form Design & Copy plugin writes. It produces field labels, calls to action (CTAs, the prompts that ask a visitor to act), consent copy, validation errors, and thank-you messages. Those pieces span the whole interaction with a form: the wording a visitor sees while filling it in, the error text that appears when an entry fails validation, and the message of thanks at the end. Automations.app describes the copy as conversion-focused.